An internal browser at a bike-share startup lists test chats and files from Claude's Compliance API without trouble. The developer adds a "remove" button using the same key, and each click fails with a 403 `permission_error`:

```text
Missing required scopes. Got: ['read:compliance_user_data'] Needed: ['delete:compliance_user_data']
```

A scope is a permission that a key carries. `Got:` shows what this Compliance Access Key holds, and `Needed:` shows what the delete endpoint requires. Reading user data grants no right to delete: a `DELETE` on chats, files, projects or code artifacts needs `delete:compliance_user_data`. The two scopes are separate so that read-only audit keys cannot delete content.

A key's scopes can't change after creation, so the developer creates a new Compliance Access Key with `delete:compliance_user_data` selected and has the button send it. Deletes made this way are permanent.